**OAuth failures and refused connections with hosted MCP servers**

If OAuth sign-in to a Server-Sent Events (SSE) Model Context Protocol server fails in a Claude Code plugin, four remedies are suggested: clear the cached tokens, check the scopes, confirm the redirect URLs, and authenticate again. A "connection refused" error points elsewhere, to the URL itself, the validity of the HTTPS certificate, the network, or firewall settings. Both checklists come from the SSE troubleshooting advice in the plugin-dev plugin's mcp-integration reference.